**`429` and the `503` refusal on a refresh**

In Linked billing (Claude Platform OAuth, beta), a customer token refresh at `auth.claude.com` that gets `429` revoked nothing. The same is true of a `503` refusal, identified by two marks: a `retry-after` header and `"type": "error"` at the top level of the body. Wait at least as long as `retry-after` says, then send the refresh again. If a `429` has no `retry-after` header, back off first. A `503` missing either mark counts as any other `5xx`, meaning the refresh might have worked.